If a Claude API key is not scoped to a single workspace, the Java client states which workspace it means. With the Anthropic Java SDK, build the client through `AnthropicOkHttpClient.builder()`, chain `.fromEnv()` for the credentials, and attach the `wrkspc_...` ID as a header. The header's name, passed as the first argument of `putHeader`, is `anthropic-workspace-id`:

```java
AnthropicClient client = AnthropicOkHttpClient.builder()
    .fromEnv()
    .putHeader("anthropic-workspace-id", "wrkspc_...")
    .build();
```